# Support reply: "My chat backend fails on every call after changing the model"

**Customer report.** A Go service that ran Claude Sonnet 5.5 with thinking turned off now gets a 400 error on each request to Claude Sonnet 5.6. The message begins:

```text
"thinking.type.between_tools" is not supported for this model.
```

**Reply.**

The failing piece is your thinking setting. `thinking: {"type": "between_tools"}` is the off switch on Claude Sonnet 5.5, and Claude Sonnet 5.6 rejects it. No replacement off switch exists, because Claude Sonnet 5.6 uses adaptive thinking on every request. You have two ways to ask for it. Leave the `Thinking` field out of your Go request (C# uses the same name, and elsewhere it is `thinking`), or send:

```text
thinking: {"type": "adaptive"}
```

Since your service ran without thinking, pair adaptive thinking with `low` effort. Set that level yourself. A request with no effort setting runs at `medium` on Claude Sonnet 5.6, down from the `high` default of Claude Sonnet 5.5, and neither default is the `low` level you want.

Once the 400 error is gone, look at how you read responses. Three changes in Claude Sonnet 5.6 can break your code while the API reports success:

1. A response may open with `thinking` blocks, so the first block is not always the answer to show your user.
2. Thinking uses part of the `MaxTokens` allowance (`max_tokens`, or `maxTokens` in Java and PHP), so revisit a limit that was sized for the answer alone.
3. The progress updates that the model writes between tool calls arrive empty by default.

Claude Sonnet 5.6 offers the best combination of speed and intelligence for well-scoped coding, agent, and enterprise workloads, so a focused backend like yours is the kind of work it suits.